Approval from Anthropic came through for a company that makes museum-guide apps, so its developer tries to fetch the list of customers who qualify. The request for the newest version returns a 404.

Approval alone isn't enough. Downloading the Enterprise Frontier Safeguards (EFS) eligibility list on Claude Platform requires that the organization is approved to offer EFS and that it has accepted the EFS terms. The credential also must not come from the platform's internal organization.

The developer should check these points for either symptom: a 404 on the request for the newest list version, or an empty `data` list. If the error remains or the list is empty, the next step is to ask the Anthropic account team.

One case differs. A platform whose customers apply to Anthropic directly doesn't get the list, so its 404 is expected.